**Attach Bundle on an existing attachment (Claude Tag)**

Attach Bundle, the endpoint of Anthropic's beta Organization API that attaches a Claude Tag Bundle to a Slack channel or Slack workspace, has a defined result for an attachment that is already in place. If the Bundle is already attached to the channel or workspace in the request, the call returns the existing Bundle Target. A Bundle Target represents a Bundle's attachment to one channel or workspace.

```
POST /v1/organizations/claude_tag/bundles/{bundle_id}/targets
```